Elena's test runner launches several shell jobs in parallel, and each begins by connecting to an MCP server. Fearing duplicate background processes, she drafts a locking wrapper and a cleanup step for leftover lock files.

The MCP Inspector's mcpdo tool (v2) already handles this race. Its daemon, `mcpdod`, starts on the first command that needs it. If two start at once, a lock file called `mcpdod.lock` lets exactly one win. The lock uses `O_EXCL`, sits in the daemon directory with mode `0600`, and holds the daemon's pid.

Her cleanup step is also unnecessary. A lock left by a dead daemon is reclaimed, so a killed run does not block the next one. A live daemon is never taken over, so a job that starts late cannot displace the daemon holding existing connections.